Suppose a team on Claude Platform encrypts a workspace under its own key and later prefers a different one. The team needs a new workspace for that, since the existing workspace can neither drop its key nor exchange it. If the goal is only fresh key material, rotating within the current key works. These limits follow from the permanence of attaching a customer-managed key (CMEK).